Feature support on Claude Models on Google Cloud (Anthropic managed) is something to verify, one feature at a time, when you migrate code from Claude Models on Google Cloud (Google managed). List the features that your code uses and check each against what the Anthropic managed offering supports. Location is a second item to check, and it applies if you call a multi-region or regional endpoint today. In that case, find out which location the Anthropic managed offering uses.